Mei maintains an internal library that three teams share: one calls Anthropic directly, one works through AWS, and one through Google Cloud. She is adding a function that retires a finished agent thread, and she has started a lookup table of version headers for each cloud.

That table is unnecessary for Archive Session Thread, the Managed Agents beta endpoint at `POST /v1/sessions/{session_id}/threads/{thread_id}/archive`. Anthropic's example requests for the Claude API, for Claude Platform on AWS and for Google Cloud (Anthropic managed) all send the same two headers:

```
anthropic-version: 2026-10-21
anthropic-beta: managed-agents-2026-04-01
```

Mei can define the pair once and reuse it. What does differ between the three is the host and the authentication: an API key as a bearer token on the Claude API, SigV4 signing on AWS, and a `gcloud` access token on Google Cloud.